**Q: As someone who maintains internal scripts, I'm curious what OpusClip's builder liked about Claude Code compared with just buying tools.**

Blake Umlauf, OpusClip's GTM (go-to-market) Engineer, gave two reasons in Anthropic's case study. The first was fit: "Claude Code made more sense for us than buying more software," he said, because it lets a small team move quickly and build lightweight tools and workflows that fit the way the team works. The second was how it handled existing code. In Umlauf's words: "It actually read my existing scripts before writing new ones. It behaved like a teammate who'd read the repo, not a stranger pasting snippets."